**Q: What security controls apply to voice recordings shared from the Claude mobile app? Encryption, access, auditing?**

Anthropic protects shared recordings both in transit and in storage. They are encrypted on the way from the Claude app to Anthropic's servers. After being saved, every shared recording, along with its transcript, is encrypted with its own key.

Access is denied by default: a recording can be opened only by approved people and systems, and each access gets logged. These protections apply to the voice mode and dictation audio you choose to share, an opt-in feature currently limited to Claude for iOS and Android on Free, Pro, Max, and Ultra plans.